Ravi administers Windows servers and inherited a script that logs the shell commands Claude Code is about to run. It was written for a Linux team, and he expects to rewrite the parsing for PowerShell.

The parsing can stay. The script is a `PreToolUse` hook, which runs before Claude Code processes a tool call, and the `tool_input` fields for the PowerShell tool match those of the Bash tool. `command` is a string holding the PowerShell command to execute, `description` is optional text, `timeout` is an optional number of milliseconds, and `run_in_background` is a boolean. An example `tool_input`:

```json
{
  "command": "Get-ChildItem -Recurse",
  "description": "List files recursively",
  "timeout": 120000,
  "run_in_background": false
}
```

What Ravi should check is the matcher: `Bash|PowerShell` makes the hook fire for both tools. The PowerShell tool's availability varies by platform.